**How does outreach-composer keep track of who's already been emailed? I've got no CRM, so I'm a bit worried about repeats.**

It keeps a record either way. The outreach-composer skill in Anthropic's small-business plugin tells Claude to log every touch, meaning each message to a contact, to HubSpot when HubSpot is connected. The log covers what was sent, when, to whom, and where the message sits in the sequence. With no CRM, Claude is to keep the record in a file, so that the next run knows who has already been contacted. The skill's reasoning is that contacting someone twice with the same opener is a visible, avoidable mistake.